An engineering manager at a logistics company watches her developers paste snippets into Claude one at a time. The answers only reflect what was pasted, and she wants Claude to draw on the company's large body of code instead. The team already uses Sourcegraph, so she looks for a way to link the two.

The Claude marketplace on claude.com lists a Sourcegraph connector that fits this goal. It connects Claude to Sourcegraph's code intelligence APIs, and the listing states its purpose as giving Claude "full enterprise-scale codebase context." That phrase is the listing's own description of the connector.

To set it up, she goes to the listing at https://claude.com/marketplace/plugins/sourcegraph-connector and selects "Add to Claude," which opens in a new tab.